**The `sessionEnded` event of the Zoom Cobrowse SDK**

`sessionEnded` fires when a cobrowse session is terminated. Its callback takes no arguments, which sets it apart from the other four Zoom Cobrowse SDK events (`sessionStarted`, `agentJoined`, `agentLeft` and `error`), whose callbacks each receive an object. The Cobrowse SDK API reference in the partner-built Zoom plugin of Anthropic's `knowledge-work-plugins` repository shows the subscription on the initialized SDK object `cobrowse`:

```javascript
cobrowse.on('sessionEnded', () => {
  // Session terminated
});
```